**I maintain a Java service, and we're about to change how many seats each plan allows. The Pmitz plugin for Claude has an item just called "pmitz." What is it for, and does my job fit?**

The item named `pmitz` implements subscription plans, feature access and usage limits in an application with Pmitz. Its description says to use it when adding or changing plan entitlements, quotas, seat limits or usage tracking. Changing the number of seats per plan is a change to seat limits, so your job is one of those listed cases. Embedded Java is also named among the settings it covers, which is relevant if that is how your service uses Pmitz.